**Structured outputs on Claude Fable and Claude Mythos**

*Fable and Mythos: can they return JSON matching a schema? Need exact model IDs, including any preview.*

Both families can. The feature is called structured outputs: you send a JSON schema with the request, and Claude's response follows it. Seven models across the two families support it on Claude Platform.

The Fable IDs are:

- `claude-fable-5-2`
- `claude-fable-5-1`
- `claude-fable-5`

The Mythos IDs are:

- `claude-mythos-5-2`
- `claude-mythos-5-1`
- `claude-mythos-5`
- `claude-mythos-preview`

Mythos has one more entry than Fable because `claude-mythos-preview` is supported too. To use one from the Python SDK, give its ID as `model` in `client.messages.parse(...)` and supply a Pydantic class as `output_format`.